Gateway and Proxy Behavior, a scope area of the MCP Enterprise Interest Group, documents enterprise deployment patterns in which Model Context Protocol (MCP) traffic routes through API gateways, load balancers, reverse proxies and security proxies. MCP moved to a stateless protocol core in the 2026-07-28 release, so the area's focus shifts away from session affinity. It turns to gaps that persist in a stateless model: header and context propagation, authorization handoff across proxies, and policy enforcement at the gateway.